Reading the word "auto" in a config, the maker of an aquarium-store inventory app concluded that his Claude agent would never ask for permission, and he skipped writing any approval code. Claude Managed Agents (beta) does not work that way. This Rust setting, with types from `anthropic::types::beta::agents`, still allows interruptions:

```rust
let toolset = BetaManagedAgentsAgentToolset20260401Params::new()
    .default_config(
        BetaManagedAgentsAgentToolsetDefaultConfigParams::new()
            .permission_policy(BetaManagedAgentsPermissionPolicy::auto()),
    );
```

Under the `auto` permission policy, a tool call can pause and wait for the developer's approval. The application's loop that streams session events is what answers it. He needs an approval function of his own that either asks a person or applies a rule he has written. When nobody is watching the run, the function should deny, and it should never allow every paused call.